# Note to a new teammate: before you run your first Compliance API delete

You now have access to our scripts for the Compliance API, which our Claude Enterprise organization uses to manage claude.ai content. Four things matter before you remove anything.

First, nothing comes back. The API can delete chats, files, project documents, and entire projects, and a successful call has no recovery window. Permanent is also not the same as complete: related content can survive, such as code artifacts that Claude created in a deleted chat.

Second, check which key you hold. Delete chat, Delete file, Delete project document, and Delete project all require `delete:compliance_user_data`. A key with only `read:compliance_user_data` lacks it, since the delete scope is a separate grant made when the Compliance Access Key is created.

Third, learn the request shape. This one removes a chat, and the other three endpoints differ only in URL:

```bash
curl --fail-with-body -sS -X DELETE \
  "https://api.anthropic.com/v1/compliance/apps/chats/$CHAT_ID" \
  -H "x-api-key: $ANTHROPIC_COMPLIANCE_ACCESS_KEY" \
  -H "anthropic-version: 2026-10-21"
```

Run it only when you have explicit authorization, because the chat, its messages, and their attached files cannot be restored.

Fourth, read the reply before you log success:

```json
{
  "id": "claude_chat_01H5CWunD7RpVJ5bHa8RCkja",
  "type": "claude_chat_deleted"
}
```

That small envelope is the confirmation, and `type` is the field to verify. For chats the value is `claude_chat_deleted`. Do not guess the values for files, documents, or projects; the response schema of each endpoint in the API reference states its exact `type`.